A summer camp organizer needs a plain, consistent look for typeset solutions and is tired of documents full of colored boxes.

The LaTeX output template in Anthropic's math-olympiad plugin (file `presentation_prompts.md`) keeps a minimal preamble. It is described as "Aletheia's environments, none of its ornament," Aletheia's PDFs being the file's model of polished output. It uses no `tcolorbox` and no custom colors. The class is an 11pt article with 1.25in margins, and the environments are theorem, lemma, claim, proposition, definition and an unnumbered remark.

```latex
\documentclass[11pt]{article}
\usepackage[margin=1.25in]{geometry}
\usepackage{amsmath, amssymb, amsthm, mathtools}
\usepackage[shortlabels]{enumitem}
\usepackage{hyperref}

\theoremstyle{plain}
\newtheorem{theorem}{Theorem}
\newtheorem{lemma}{Lemma}
\newtheorem{claim}{Claim}
\newtheorem{proposition}[theorem]{Proposition}

\theoremstyle{definition}
\newtheorem{definition}[theorem]{Definition}
\newtheorem*{remark}{Remark}
```

The organizer can place these lines above `\begin{document}` in every solution file.